After a two-week trial, Samuel's media company ends browser sign-in for terminal users. He flips the setting back and assumes the developers' laptops are now clear of the sign-ins they made during the trial.

They are not. His organization manages Claude Code from the Enterprise Admin Console, and its connection uses the `broker` flow, the operating system's Microsoft Entra sign-in. Turning off **Allow Claude Code to sign in with the browser instead of the Entra broker** restores the switch-off behavior the next time each developer starts Claude Code. With a gateway or Amazon Bedrock proxy, for example, Claude Code again can't use it. The change revokes nothing, however, and the stored sign-in stays on each computer. To delete it, Samuel asks every developer to run this in their terminal:

```
claude auth logout
```